**Where `"skill"` and `"custom"` appear in a retrieved Claude API skill**

The values `"skill"` and `"custom"` both belong to a field named `type`, but at different levels of the JSON. `"skill"` sits at the top level, while `"custom"` sits inside the `source` object, written `{"type": "custom"}`. A timestamp such as `2024-10-30T23:58:27.427722Z` fills `created_at` and `updated_at`, and `skill_01JAbcdefghijklmnopqrstuvw` illustrates `id`, although the shape of IDs may change over time. All of these come from the example 200 response of the Claude API's beta Get Skill endpoint, `GET /v1/skills/{skill_id}`.